Whose health data it is makes no difference to one Claude Platform restriction. Protected health information (PHI), whether it's a company's own or something the company submits for a customer, must not be sent to a workspace that uses Enterprise Frontier Safeguards (EFS). Having signed a Business Associate Agreement (BAA) with Anthropic doesn't create an exception, since that agreement doesn't cover EFS, and the service isn't HIPAA-eligible.